**A shared request builder that adds one extra field**

A fitness-plan app calls claude-opus-5-6 without any `thinking` field. Its retry path uses a shared builder that always states thinking as off for the backup model:

```json
{"thinking": {"type": "disabled"}}
```

The developer suspects that this addition spoils the credit for a refused request, since `thinking` normally has to match between the two calls.

Fallback credit on Claude Platform (beta, header `fallback-credit-2026-07-01`) permits it. If the refused request left out `thinking`, the retry that redeems the token can send `{"type": "disabled"}`.

One combination is excluded. A token from a request with `server-side-fallback-2026-07-01` lets a retry leave out a field whose value the fallback model rejects, such as `output_config.effort` or `output_config.task_budget`. A retry that drops a field under that rule can't also add disabled thinking, so the builder must skip the addition there.